Several app teams share Fatima's organization, and each sets its own preference for where Claude inference runs. She has been tracking the allowed choices in a wiki page, and she wants the Workspace itself to hold the list.

The Claude API's Update Workspace endpoint (`POST /v1/organizations/workspaces/{workspace_id}`, beta organization API) has a `data_residency` parameter for the workspace's data residency configuration. Inside it, `allowed_inference_geos` states which inference geos are permitted. It takes one of two forms: an array of specific geos drawn from `"global"` and `"us"`, or the plain string `"unrestricted"`, which allows all geos.

To permit only `"us"`, with a default that belongs to the list:

```json
{
  "data_residency": {
    "allowed_inference_geos": ["us"],
    "default_inference_geo": "us"
  }
}
```

To allow every geo, Fatima writes `"allowed_inference_geos": "unrestricted"`, a string with no array brackets.